`MCP endpoint not found at <origin>. Check the URL in your MCP config.` is the message Claude Code displays when you select a server in the `/mcp` panel and that HTTP MCP (Model Context Protocol) server returned `404 Not Found`. The message gives only the URL's origin, such as `https://mcp.example.com`, and leaves out the path. To fix it, view the full configured URL, compare its path with the MCP endpoint path in the server's documentation, then remove the server and add it again with the correct URL:

```bash
claude mcp get <name>
claude mcp remove <name>
```